**Where to look for attribution failures in batch jobs**

Look in the per-request results, because the create response may show nothing wrong. Suppose an end customer's ID has a valid shape but fails the remaining validation. Sent on a single Claude API Messages request, it produces an immediate `400` `invalid_request_error`. Sent on a Message Batches create call, it passes, and each request later comes back `errored` with an `invalid_request_error` inside. The reason is that batch creation checks only the format of the `anthropic-user-profile-id` value, unless a user profile is attached to the workspace.